Teams that deploy Claude in their products can expect technical guidance from Anthropic on how it marks Claude-generated content and how those marks are detected, to be shared as it becomes available. The aim is to help those teams meet transparency obligations of their own, while each team makes its own assessment of what Article 50 of the EU AI Act demands. Anthropic ties this support to its commitments under the EU's Code of Practice on Transparency of AI-Generated Content.